**Q: What does a routine Cowork task at Thomson Reuters look like, and how finished is the result?**

CTO Joel Hron gave Anthropic the example of product analytics on NPS data. A team gives Cowork, Anthropic's product that lets Claude complete tasks autonomously, an Excel file of survey scores and written feedback, plus a clear prompt such as: "Compare performance across quarters, identify major themes in the comments, highlight what is changing, and draft a summary for a leadership readout."

Hron said Cowork can analyze the structured data and synthesize the comments into themes tied to the numbers. It returns a structured analysis and draft narrative that can be shaped into a memo or presentation. He cautioned, "It is not publish-without-review." Teams validate the numbers and refine the narrative.